Five dimensions typically cover the success of a life sciences AI pilot: how much the tools are adopted, how much efficiency they bring, the quality of their outputs, their scientific and regulatory impact, and user satisfaction. Concrete metrics should be fixed ahead of any pilot's launch, in terms that stakeholders both understand and accept. Anthropic lays out this five-part framework in its Enterprise AI Transformation Guide for Life Sciences.